The CTO of a specialist software firm is deciding whether to build the reasoning part of an AI assistant in-house or concentrate on what the firm knows best. Pendo faced the same choice while building Novus, its product for detecting and fixing usability issues. Zain Lakhani, Pendo's Chief AI Officer, said the company learned quickly that it is not a coding agent company and does not want to be one. Pendo offloads the bulk of the intelligence onto a cloud agent, leaving the coding and reasoning to Claude through Claude Managed Agents. What Pendo injects is its own expertise: how to instrument product analytics for a rapidly evolving product, the best way to use that data, and what good product usage looks like.